To have a coding agent check the criteria kept in `tests/kane/`, or execute end-to-end tests or agent tests, a user of the Kane CLI Agent Tests plugin asks it to run, execute, verify or check them. One skill is reserved for such requests only. It uses the repo's own runner for tests written in the repo's own framework, and it is named `run-kane-tests`.